**Q: I'm curious how a big nonprofit staffs an AI rollout. At Prosper Global, is there one person actually in charge of Claude, and what does the job cover?**

Yes. Nayid Orozco, AI Solutions and Delivery Manager at the humanitarian organization Prosper Global, is responsible for its Claude deployment. Orozco works in the organization's Technology for Development group. The role runs from administering the Claude Enterprise workspace to setting the guidelines that govern what data can be used. In Anthropic's "Claude for Nonprofits" Q&A, Orozco also described serving as a link between the teams that use Claude and Prosper Global's legal and data protection colleagues.